**Review: a draft `sep-1234.yaml` traceability file**

A sponsor is reviewing a traceability file under SEP-2484, the Model Context Protocol (MCP) Process proposal created 2026-03-27 (status Final, preserved as a historical record). A traceability file maps a SEP's normative requirements to conformance checks or to documented exclusions. Suppose the hypothetical SEP 1234 has four MUST-level statements, one SHOULD about `qux`, and one MAY. The author submits this draft:

```yaml
sep: 1234
spec_url: https://modelcontextprotocol.io/specification/draft/section#anchor
requirements:
  - check: sep-1234-foo-present
    text: "MUST include `foo` in the response"
  - check: sep-1234-bar-absent
    text: "MUST NOT send `bar` before initialization"
  - text: "MUST retry on 503"
    excluded: "Requires fault injection; not currently supported by framework"
  - text: "MUST be rendered in a monospace font"
    excluded: "Client rendering; not observable at the protocol level"
```

**Structure.** The top-level keys `sep`, `spec_url` and `requirements` are right. Tested rows use `check` and `text`, and untested rows use `text` and `excluded`.

**Missing row.** The SHOULD statement is absent. SHOULD and SHOULD NOT need rows just as MUST and MUST NOT do, and so do SHALL, REQUIRED and RECOMMENDED. Its check will report a warning rather than a failure.

```yaml
  - check: sep-1234-qux-present
    text: "SHOULD include `qux` when available"
```

Omitting the MAY statement is fine.

**The 503 row.** Retrying is observable behavior that the framework cannot express yet, which makes it a framework gap. Such a row should link a tracking issue:

```yaml
    issue: https://github.com/modelcontextprotocol/conformance/issues/N
```

**The font row.** Client rendering is not protocol-observable, so the `excluded` reason is enough.

**Limits of this review.** The sponsor verifies completeness and has the final call on what counts as a normative requirement. The sponsor does not review the test code, which goes through the conformance repository's normal PR review.